**Starting the Kotlin MCP weather server in production and in development**

For production use, the example Kotlin Model Context Protocol (MCP) weather server is packaged first and launched second: Gradle builds a shadow JAR with the `com.gradleup.shadow` plugin, and Java (JDK 17 or later) runs the file `build/libs/weather-all.jar`.

```bash
./gradlew build
java -jar build/libs/weather-all.jar
```

While the code is still being developed, a single Gradle command runs it directly.

```bash
./gradlew run
```

Both routes begin at the same one-line main function, which calls the server initialization function `runMcpServer()`.

```kotlin
fun main() = runMcpServer()
```